Oleg needs a job to reach several servers that share one domain, so he writes a single pattern with an asterisk in the firewall's host list. The next CI run goes red, and he wants to know why.

His repository is anthropics/claude-agent-sdk-typescript, where `.github/egress-firewall.yaml` is the network allow list: the hosts that jobs calling Claude may reach, besides any that GitHub's firewall allows by default. The check `.github/workflows/workflow-hardening.yml` fails in four situations involving that list: when it is missing, when it is empty, when it is not set to `mode: enforce`, and when it names a host with `*`. Oleg hit the fourth. To pass, he removes the entry with `*` and names the hosts without it, following the file's header as the repository's `CLAUDE.md` directs.